`description` is an optional field in each entry of a gateway's `/v1/models` response. Claude Code shows it on the discovered model's entry in the `/model` picker, collapsed to one line. An entry that has no `description` reads "From gateway" instead. Before Claude Code v2.1.257, every discovered entry read "From gateway".